`SESSION_ID` is the shell variable in which the self-hosted Claude Managed Agents quickstart keeps a new session's ID. The `ant` CLI fills it after two lookups, one for the agent named `Quickstart agent` and one for the Compose stack's environment, `compose-sandbox`:

```bash
AGENT_ID=$(ant beta:agents list --format raw \
  --transform 'data.#(name=="Quickstart agent").id' --raw-output)
ENVIRONMENT_ID=$(ant beta:environments list --format raw \
  --transform 'data.#(name=="compose-sandbox").id' --raw-output)
SESSION_ID=$(ant beta:sessions create --agent "$AGENT_ID" \
  --environment-id "$ENVIRONMENT_ID" --transform id --raw-output)
```

The last command starts the session, and `--transform id --raw-output` makes the session's ID the captured value. You later pass it to `ant beta:sessions connect`.